**Comparing two descriptions of Seo Pop: the plugin summary and the skill**

The Claude marketplace listing for the Seo Pop plugin describes its subject twice. A summary states what the plugin covers in SEO (search engine optimization) and AI search, for one website or many. A separate description says when the seo-pop skill, one of the plugin's components, should be used: whenever a user asks about a website's SEO or AI search presence.

**Topics worded identically.** Site audits, keywords, backlinks, competitors and content briefs appear in both places. The plugin summary lists them as areas covered, and the skill description lists them as subjects of user questions that call for seo-pop.

**Rankings.** The two texts use different terms here. The plugin summary says "rank tracking," while the skill description says "Google rankings."

**Mentions in AI products.** ChatGPT, Gemini and Perplexity are named in both. The summary refers to "ChatGPT, Gemini and Perplexity mentions," and the skill description specifies that these are "brand mentions."

**The end of the summary.** The plugin summary closes with two further items, Business Profile and Maps rank grids.

A user's request shows how the two descriptions meet. Someone who asks Claude about the backlinks or competitors of a website is raising a topic that the listing says Seo Pop covers, and is also asking the kind of question for which the seo-pop skill is intended.